A newly hired in-house IP counsel installed Anthropic's ip-legal plugin, from the claude-for-legal repository, an hour ago. She tries a patent check on a sensor design straight away, and instead of a memo she is pointed to a setup command.

The fto-triage skill, which takes a first look at patents that might block a product (freedom-to-operate triage), tells Claude to begin by reading the practice profile at this path:

```
~/.claude/plugins/config/claude-for-legal/ip-legal/CLAUDE.md
```

If that file contains `[PLACEHOLDER]`, the skill says to stop and direct the user to:

```
/ip-legal:cold-start-interview
```

The cold-start interview writes the practice profile, through which the plugin learns a practice's enforcement posture, portfolio and approval matrix. Her file still held the placeholder because she had not yet run the interview.